**The 24-hour cancellation window for Claude Pro, Max, and Ultra**

A Claude Pro, Max, or Ultra subscription should be cancelled at least 24 hours before the next billing date if the subscriber wants to avoid being charged for the next billing period. The same 24-hour guidance holds for plans bought on claude.ai, in Claude Desktop, in Claude for iOS, and in Claude for Android. Cancelling ahead of that deadline doesn't shorten access, since the paid plan runs to the end of the current billing period.